**A colleague set up our first customer-managed key by clicking "Add key" and "Verify" in the Claude Console. I can't find Admin API methods with those names. Is that Console-only?**

No, the Admin API on Claude Platform covers both actions for customer-managed encryption keys (CMEK) under different names. **Add key** in the Claude Console corresponds to creating an external key, and **Verify** corresponds to validating that external key.

In the Python SDK, the method behind the first job is `client.organization.external_keys.create(...)`, and the second is `client.organization.external_keys.validate(...)`, which takes the external key ID:

```python
client = anthropic.Anthropic()

validation = client.organization.external_keys.validate("ekey_<id>")
```

Replace `ekey_<id>` with the `id` that the create call returned.